**Q: Can Claude edit or retire a SNOMED code through the SNOMED CT Terminology connector?**

No. Every tool in the SNOMED CT Terminology connector is read-only, and the connector never modifies terminology data. Through it, Claude can read from SNOMED CT, the clinical terminology owned by SNOMED International: it can look up concepts, validate that a code exists and is active, test subsumption between concepts, navigate the hierarchy and expand value sets. None of the connector's 15 tools changes the terminology.